During a practice session with Anthropic's Agent SDK workshop (anthropics/agent-sdk-workshop), Tomás switches on a specialist that a colleague wrote and sees a warning printed when he starts the run. He assumes the run has failed and reaches for the keyboard to stop it.

Nothing has crashed. His colleague listed tool categories for that sub-agent (a specialist the main agent delegates to) in `SUBAGENT_REQUIRES`, the workshop's optional Python dict mapping each sub-agent's name to the categories it needs to be useful. When someone enables such a sub-agent without those categories, the workshop runner prints a warning. It is non-fatal and meant as a heads-up. Tomás can let the run go on, or look up the sub-agent's entry in `SUBAGENT_REQUIRES` to see which categories he is missing.